**Who spoke at the community general session at Code w/ Claude in San Francisco, and when was it on?**

Boris Cherny of Anthropic was the listed speaker. The session, titled "Community general session," was part of Code w/ Claude 2026 San Francisco, Anthropic's developer conference. It was scheduled for May 7, 2026, in San Francisco, USA, in a morning slot running from 09:30AM to 09:45AM, which gave it 15 minutes on the agenda. Cherny was the only speaker named for it.